**How to go from an idea to an order with the Merch Maker plugin**

These steps follow the workflow that the Claude marketplace listing for Merch Maker describes. Merch Maker is a plugin for designing custom merchandise in a chat.

1. **Connect and sign in.** When you connect the plugin, you sign in to Merch Maker with an email code.
2. **Say what you need.** Typical requests are hoodies for an event, shirts for your team, or a gift with your logo. The listing says that Merch Maker responds by suggesting products.
3. **Supply your brand.** The plugin reads it from your website or from a logo that you upload.
4. **Review the options.** Merch Maker prepares design options on real products, each shown with a price.
5. **Choose and refine.** Pick the options that you like and describe any changes in plain words.
6. **Save your picks.** Chosen designs go into a collection, the saved set of designs that you want to keep.
7. **Decide how to finish.** You can order for yourself or the team, share a group-buy link so that everyone picks their own size, or publish a small storefront.
8. **Confirm and pay.** Payment and checkout happen securely on merchmaker.ai and never in the chat. According to the listing, Merch Maker never places an order or takes payment on its own, so you confirm and pay on the checkout page yourself.